Six months after her team chose a database for their mobile game's backend, Hana can't find any write-up of the decision. Now a similar choice is coming up for caching. She wants it recorded this time, and she also wants a critical read of a decision write-up that a colleague drafted last week.

The `/architecture` skill in Claude's Engineering plugin handles both requests. It creates or evaluates an architecture decision record (ADR), the document that captures an architectural choice. Hana adds the Engineering plugin in Claude Cowork, runs `/architecture` to create an ADR for the caching choice, and runs it again to evaluate her colleague's ADR. The same plugin's `/system-design` skill covers the neighboring job of designing systems, services and architectures. If an admin manages plugins, the plugin may not be available to her yet.